Required or optional is the test for whether a one-value field loses its enum in the Claude API SDKs for API version `2026-10-21`. Required fields with a single possible value became constants, and their enum types were removed. Optional ones were left with their enums. In C# SDK v13, the beta property `BetaManagedAgentsGlobToolConfigParams.Type` is an example of the optional kind, and in Go SDK v2 the beta field `BetaManagedAgentsBashToolConfigParams.Type` is another.